**The schema for `anthropic_beta_deployment` lists `timezone` under optional attributes, so I can skip it in my cron schedule?**

Don't skip it. In the Anthropic Terraform provider's reference, `schedule.cron.timezone` does appear under the optional attributes, but its own description begins with "Required." Include it whenever you define a cron schedule.

The value is an IANA timezone identifier, such as "America/Los_Angeles" or "UTC", and it is validated against the IANA timezone database.

```terraform
schedule = {
  cron = {
    expression = "0 9 * * 1-5"
    timezone   = "UTC"
  }
}
```